Dolores, a Microsoft 365 administrator at an agency in a GCC High tenant, had a file to roll out so staff could use Claude inside Excel, Word, and PowerPoint. A colleague told her to look for the Integrated apps page, but she couldn't find it anywhere in her admin center.

Nothing was wrong with her tenant. Microsoft doesn't offer the **Integrated apps** page in its government clouds. For that reason, GCC, GCC High, and DoD tenants deploy the Claude for Microsoft 365 add-in for Claude for Government from **Settings > Add-ins** in the Microsoft 365 admin center, which Microsoft calls Centralized Deployment. The add-in, in early access in Claude for Government, is installed by uploading its manifest, a small XML file that tells Office where to load it from, and assigning it to users.